**I assumed the six-month payoff from the bio-research plugin's scientific-problem-selection skill would be a published paper. Is that what it expects?**

No. Anthropic's scientific-problem-selection skill, which helps scientists choose and plan research projects, places "published results or strong progress" at the 2-year horizon. Its three expected 6-month outcomes are about how the work runs. The first is faster decisions, because the scientist now has a framework. The second is productive handling of adversity. The third is no existential crises, because risks have been mitigated. These are outcomes that the skill, found in the bio-research plugin of the knowledge-work-plugins GitHub repository, says it expects at six months.